# Troubleshooting: Anthropic can't reach an Inference hooks endpoint

This entry is for Claude Enterprise organizations, the only ones with Inference hooks, whose AI security server (the HTTPS service that returns allow or deny verdicts) isn't being reached. Compare the configured URL and its host with these causes.

**The URL points at a tunnel.** Reverse-tunnel hosts, ngrok and similar services among them, are unsupported and are blocked by Anthropic's network policy. Move the server to a domain you control.

**The host is `localhost` or an IPv6 address.** Anthropic refuses both kinds of URL.

**The host has only IPv6 addresses.** An IPv4 address is required. On a host with both families, Anthropic still uses IPv4, so confirm that the server answers there.

**The address isn't publicly routable.** Connections to private, loopback, and carrier-grade NAT ranges are refused at connect time.

**The scheme or port is wrong.** The endpoint has to be an `https://` URL on port 443.

**The certificate isn't publicly trusted.** It must validate against the public CA trust store.

**The server answers with a redirect.** The configured URL has to be the final destination, and the server must respond to it directly. If a proxy redirects `/verdict` to `/verdict/`, for instance, either remove that rule or have the administrator configure the address the redirect points to.

**The route expects a suffix.** Anthropic appends no fixed path to the configured URL. The full URL the administrator entered is where the `POST` goes, so the server must handle exactly that path, which can be any path you like.